Yusuf, a journalist who codes on weekends, has set up Claude Opus 5.5 with LlamaIndex in Python and indexed a sample Paul Graham essay. Before pointing the setup at his interview transcripts, he wants one quick check with a known result to compare against.

The Claude Cookbook notebook "RAG pipeline with LlamaIndex" (March 1, 2024) ends with such a test. It sends a plain-language question to the query engine, the object created from the index, and prints the response:

```python
query_engine = index.as_query_engine(similarity_top_k=3)
response = query_engine.query("What did author do growing up?")
print(response)
```

The notebook's sample output draws on the essay. It says that the author worked on writing and programming outside of school before college, mentioning short stories and 9th-grade programs on an IBM 1401 in an early version of Fortran with punch cards. Yusuf checks that his own answer covers those two activities.